**Which models fit a million tokens in Claude Code**

A developer on Pro, Max, Ultra, Team or Enterprise who wants a million tokens of capacity in Claude Code has ten models listed at that size with no added conditions. By family, they are Claude Haiku 5.5; Claude Sonnet 5 and 5.5; Claude Opus 4.7, 4.8, 5 and 5.5; and Claude Fable 5, 5.1 and 5.2. Three of them, Claude Fable 5, Claude Opus 4.8 and Claude Opus 4.7, hold only 500K tokens in Claude chat, so their context window is twice as large in Claude Code.